# Why a syntax score is either 10 or 0

In code-based grading of Claude's output, as taught in Claude Academy, a syntax score takes one of two values. A 10 is a perfect score and means that the output, after `text.strip()`, parsed as its format. A 0 means that the parser raised an error, so the syntax is invalid. These values come from the syntax validators, three Python functions named `validate_json`, `validate_python` and `validate_regex`. The regex version follows the same try-and-score logic as the other two:

```python
import re

def validate_regex(text):
    try:
        re.compile(text.strip())
        return 10
    except re.error:
        return 0
```